Working with Linear issues from a Claude Managed Agents session means reaching a third-party service, so the agent config declares an MCP server and the developer brings a Linear API token at kickoff. GitHub and Slack follow the same route, each with its own credential. A different case arises when the developer's application has to respond to the call through handler code that the developer writes. Only then does a custom tool (name, description, input schema) apply.